**Q: What checks does sign-up go through in the auth example from Anthropic's "Scaling agentic coding across your organization" guide, and in what order? And what counts as a strong enough password?**

The `register` method of the sample `AuthSystem` class validates input first. It tests the email format with a regular expression, confirms that the password matches its confirmation, and checks password strength. Next it rejects duplicates:

```python
if self.db.user_exists(email):
    raise ValidationError("Email already registered")
```

Only after those checks does it hash the password and create the user. The password rule requires at least 8 characters, including an uppercase letter, a lowercase letter, a digit and a special character from `@$!%*?&`. Each failed check raises a `ValidationError`, with messages such as "Invalid email format" or "Passwords do not match".